After a one-line change, a nonprofit's volunteer-scheduling tool no longer starts inside Claude. The developer had hoped to let it sit beside the chat, and his logs now show an invalid params error.

The tool is an MCP App, and the change was to the second argument of the MCP Apps SDK's `App` constructor in the script of the view, the rendered instance of the app's UI:

```js
{ availableDisplayModes: ["inline", "sidebar"] }
```

The SDK defines only `inline`, `fullscreen`, and `pip`. When `availableDisplayModes` contains an undefined value such as `sidebar`, `ui/initialize` fails with an invalid params error. `app.connect()` then rejects, and the view doesn't start. Since Claude uses `fullscreen` for both the side panel and full screen on the web and in Claude Desktop, the fix is:

```js
{ availableDisplayModes: ["inline", "fullscreen"] }
```